A market-research product uploads reports, runs agent sessions over them and streams answers to analysts. It currently uses a workspace API key. The team is moving to short-lived tokens obtained through its identity provider and wants the new credential to reach everything the key reached.

With Workload Identity Federation, the federation rule's `oauth_scope` sets what the minted access token can call. The team should choose `workspace:developer`, because it matches the access that a workspace API key in the same workspace has.

This scope grants all non-administrative Claude API endpoints in the rule's workspace: Messages (streaming and token counting included), Models, Managed Agents and their sessions, Files, and Skills. Administrative endpoints fall outside it. After migrating, the team unsets `ANTHROPIC_API_KEY`, since that variable overrides federation entirely in the Anthropic SDK.